`composer require "anthropic-ai/sdk:^0.61"` pins the Anthropic PHP SDK to its 0.x line. The pin is for using a model older than Claude 4.7 on Amazon Bedrock. From 1.0.0 on, the SDK sends API version `2026-10-21`, and Bedrock accepts that version only for Claude 4.7 and later.

```bash
composer require "anthropic-ai/sdk:^0.61"
```